**Q: I'm new to tool use with the Claude API. When I loop over a tool runner, what am I getting each time, and do I have to execute the tools myself?**

Each item is a message from Claude, and the tool execution is done for you. The tool runner, a beta feature of the Claude SDKs, is an iterable. On every pass it looks at whether Claude asked to use a tool. If Claude did, the runner calls that tool, sends its result to Claude automatically, and then yields Claude's next message so your loop continues. In Java, with a `BetaToolRunner` named `runner`, printing each message takes only this:

```java
for (BetaMessage message : runner) {
    IO.println(message);
}
```

The loop body contains no code for dispatching tools or returning results.